**Questions a security reviewer asks about secrets in Claude Managed Agents**

*If a malicious web page hijacks the agent, can it print our tokens?*

It cannot read them from the sandbox, which is the container where the agent's code runs. A vault, the Anthropic-managed credential store, never places its contents there. Anthropic-side proxies attach each credential only once a request has left the sandbox, so scripts the agent writes have nothing to find, even under prompt injection.

*Is there any way back in?*

There is one. Responses reach the sandbox unredacted, so a service that returns the credential, such as an endpoint that echoes request headers, hands it to the agent. Allow only hosts you trust.

*How does an MCP tool call authenticate, then?*

The call is routed through an Anthropic-side proxy. That proxy fetches the credential from the vault and adds it to the outbound request, so the MCP token stays outside the sandbox.

*And pushing code to GitHub?*

For attached GitHub repositories, `git pull`, `git push` and GitHub REST calls pass through a git proxy. The proxy injects the `authorization_token` of the `github_repository` resource after the request exits the sandbox.

*What does the agent see if it prints an environment variable backed by the vault?*

An `environment_variable` credential shows up as an opaque placeholder. The real value is swapped in at egress, and only for requests bound for that credential's allowed hosts.

*Could we skip all this and paste the key into the system prompt?*

Don't. A key placed in the system prompt or in a user message persists in the session's event history.